**Q: Where does the entity-compliance skill get its entity data, and where does it save the tracker?**

The entity-compliance skill in Anthropic's corporate-legal plugin tells Claude to begin by loading the plugin's practice profile and reading what sits under its `## Entity Management` heading: the entity table, the jurisdictions and the registered agent. That file is:

```
~/.claude/plugins/config/claude-for-legal/corporate-legal/CLAUDE.md
```

Claude then routes to the mode that matches the flag and reads and writes the tracker here:

```
~/.claude/plugins/config/claude-for-legal/corporate-legal/entities/compliance-tracker.yaml
```

After any update, the skill instructs Claude to show a summary of the changes it made and the next action to take.